Part 5 of the `cold-start-interview` skill in the legal-clinic plugin (anthropics/claude-for-legal) covers practice-area templates and takes 1-2 minutes. For every practice area the clinic handles, Claude is to ask the professor which 3-5 documents students draft most often. Each document named becomes a template that the `/draft` command can start from, while anything left off the list falls back to a generic first pass. If the professor already has templates, the skill says to ingest them; if not, it says to note which ones need to be built.